**`user_actor`, `api_actor`, and `service_account_actor`**

These three `actor` types describe the sender of a flagged message on Claude Platform, as returned by the Safety Cases API (beta, part of the Compliance API):

| `actor` type | Fields | Sender |
| --- | --- | --- |
| `user_actor` | The account's `user_id` and `email_address` | A personal key or a user's sign-in |
| `api_actor` | The key's `api_key_id` | A workspace key |
| `service_account_actor` | `service_account_id` | A service account |